**System prompt line for progress updates**

A progress-update instruction is a short system prompt line that tells Claude Fable 5.1 when user-facing text is wanted and what each update should contain. It suits pair programming and other human-in-the-loop work. An example:

```text
Before you start, say in a line what you're about to do; brief updates while you work help the user follow along. Close with a short recap that stands on its own — what you found, what you did, and what's next — so a reader who only sees the last message has the full picture.
```